**I'm developing a Zoom App on my laptop through ngrok. My tunnel address changed this morning. I think I need to go update the Marketplace config every time that happens. Do I?**

You do. The Zoom Apps SDK 5-Minute Preflight Runbook, part of the partner-built Zoom plugin in the anthropics/knowledge-work-plugins repository, says to update the Marketplace config whenever the tunnel URL changes.

It also says local development should go through a stable HTTPS tunnel, either ngrok or an equivalent, so your choice of tool fits. A stale URL matters enough that the runbook's blank panel triage includes confirming that the local tunnel URL in the app config matches the currently active tunnel.